**We changed several Claude Tag settings last month, and I can't find any trace of them in the Activity Feed. What gets left out?**

Check first whether the Compliance API was on for your organization at the time. The Activity Feed records Claude Tag changes only while it is on, so anything changed before it was first enabled, or during a period when it was off, leaves no event.

Even with the Compliance API on, three kinds of requests to the Claude Tag API (beta, Claude Enterprise organizations only) record nothing:

* `GET` requests
* Requests that change nothing, unless they send a secret
* Requests that are refused before anything is stored